**Q: Summ connector: tool names for reports, tax and portfolio data?**

For reports, tax and portfolio data, the Summ connector's Claude marketplace listing includes these tools:

```
get_tax_report
export_report
get_tax_settings
get_portfolio
get_data_issues
get_amma_statement_status
get_dividend_reinvestment
get_pending_corporate_actions
```

It also offers `get_plans` and `get_summ_skill`. The connector gives an AI assistant direct access to your account with Summ, a service that produces crypto tax reports. The listing says that, once connected, you can ask the assistant to check capital gains, income and inventory reports for any tax year, and to review your tax settings and see how they affect a calculation.